**I assume that if I connect the Trainual plugin, Claude can see everything in our company's Trainual account. Right?**

No. The Trainual listing on the Claude marketplace says plainly: "Access follows your Trainual permissions." Through Claude you reach what your Trainual permissions already allow, not the whole account regardless of your role.

Within that limit, the listing describes the benefit as answers "grounded in how your company actually works," and it names three areas that those answers draw on: Training, Operations, and Performance. So the scope spans all three areas, but how much of each one you can query depends on the permissions your Trainual user has.